**Q: Our automated security reviews run Claude Code on Opus, and the bill keeps growing. What levers do we have?**

Start with the model. For automated workflows such as security reviews, switching from Opus to Sonnet saves cost. Choose the model with this Claude Code option, supplying a model alias or name:

```bash
claude --model <alias|name>
```

The Claude Console supplies the remaining controls. Monitor usage in your Console dashboard and set appropriate rate limits. Use Workspaces to set more granular spend limits for different user groups. The Console also lets you view spend per API key, so you can see what each key costs.